**Q: Spotify's automated code changes were LLM-powered from the start, right?**

No. Spotify's original fleet management infrastructure, which applies changes across its many repositories, used no language models. According to Niklas Gustavsson, Spotify's Chief Architect and VP of Engineering, it merged millions and millions of automated pull requests, and all of them relied on deterministic scripts that made code or configuration changes. When Boris Cherny asked whether this meant traditional static analysis such as AST (abstract syntax tree) transformation, Gustavsson confirmed it.

The approach had a limit. Gustavsson said code has an enormous API surface, so changing it gets complicated very quickly, and Spotify soon hit a ceiling on how complex its scripted changes could be.